Request logs from a library-catalog tagging tool show two credentials on each Claude API call: the vendor's API key and a library's bearer token. The developer figures that the narrower credential will be honored.

The opposite is true. The library's token is an OAuth access token issued through Linked billing (Claude Platform OAuth, beta), able to bill only that library. When a client sends it together with an API key, the key wins, the Claude API authenticates with the key, and the request isn't limited to the library. The Models endpoints behave differently, because there a request carrying both can be refused.

For a raw HTTP request, the token goes in the `Authorization` header as a bearer token with no `x-api-key` header, and `ANTHROPIC_API_KEY` is unset in that process.